**"How Anthropic uses Claude" series: the Jared Sires story**

"How Anthropic uses Claude" is a series of stories published by Anthropic. One entry, dated June 5, 2026, is titled "How one Anthropic seller rebuilt his team's workflows with Claude Code." It follows Jared Sires, who had never opened a terminal before joining Anthropic and whose tools came to be used by Anthropic's Sales team. The products listed for the piece are Claude Code and Claude Cowork.